**We call Claude Opus 5.6 through Amazon Bedrock and Google Cloud. I expected Enterprise Frontier Safeguards to always put that model's data in our bucket. Is that right?**

Not necessarily on those platforms. On Amazon Bedrock, and on Claude Models on Google Cloud (Google managed), Enterprise Frontier Safeguards (EFS, in beta) might not write Claude Opus 5.6 data to your bucket. On both, eligible customers can qualify for Zero Data Retention (ZDR) on Claude Opus 5.6 without having a bucket.

For Google Cloud there is a further step. Having a bucket isn't confirmation, so ask your Anthropic account team to confirm ZDR for Claude Opus 5.6 before you rely on it.